**When an OAuth issuer does not match the metadata URL**

A mismatch between the issuer declared in an OAuth authorization server's metadata and the URL of that metadata causes a validation failure in third-party (3P) deployments of Claude Desktop. A temporary, vendor-specific exception to this rule had existed. Claude Desktop v2.7032.0, released on 2026-09-22, took the exception out, so such metadata is once more rejected by custom connector validation.